**Clicking links in an HTML file Claude made: why do some ask first?**

*Claude built me a little HTML report in Cowork. Most links open right away, but one showed a confirmation box.*

When you click a link to a website in the preview of an HTML file that Claude wrote, Claude Desktop opens the website in your browser. For some links it shows the full address and asks you first, for example if the address is very long or leads to a Claude page. Select **Open link** to open the website, or **Cancel** to stay in the file.

This concerns links that you click yourself. It also applies if your organization deploys Claude Desktop with its own model provider. It describes the latest version, and earlier versions can differ.